An encyclopedia app asks Claude for a lengthy article, and the response stops at its output limit. The developer has switched on continuation but is searching the `content` array for the value needed to pick the article up again.

In Resumable Messages (beta on the Claude API, header `resumption-2026-10-08`), that value is the resumption token, and it lives in `stop_details.resumption`. The `content` array holds only the complete blocks. These fields of a paused response show a turn that finished a `thinking` block and then reached `max_tokens` inside a text block:

```json
{
  "content": [{ "type": "thinking", "thinking": "", "signature": "EqQBCgIYAhIM..." }],
  "stop_reason": "max_tokens",
  "stop_details": {
    "type": "max_tokens",
    "resumption": { "type": "available", "token": "Er0BCkYIBxgC..." }
  }
}
```

The type `available` means that the turn can be resumed. The app sends the complete blocks back with that token, and Claude continues from where it stopped.